The atlasFindings plugin for eSentire Atlas, listed on the Claude marketplace, contains five tools named for assets, vulnerabilities and patches:

```
get_asset
list_assets
get_vulnerability
list_vulnerabilities
list_missing_patches
```

Two are named for assets, two for vulnerabilities and one for missing patches. Querying assets is one of the uses the plugin's listing describes.